**Two ways to control what a skill produces**

Anthropic's GitHub repository anthropics/financial-services contains vertical plugins, which bundle skills, slash commands and data connectors by financial-services vertical. One of them, financial-analysis, includes a skill called skill-creator. Among its reference files is output-patterns.md, at `plugins/vertical-plugins/financial-analysis/skills/skill-creator/references/output-patterns.md`. The file describes two patterns and says when they apply: "Use these patterns when skills need to produce consistent, high-quality output."

The first is the Template Pattern. A skill author who uses it supplies a template for the format of the output, such as a skeleton of headings with bracketed placeholders. No single degree of rigidity is prescribed. The file's instruction is to "Match the level of strictness to your needs," so one skill may demand an exact structure while another offers only a default.

The second is the Examples Pattern. It is meant for skills where the quality of the output depends on seeing examples. The author writes input/output pairs into the skill, each showing a sample input next to the output that should result from it.

These two patterns communicate in different ways. A template describes the shape of the result in advance and leaves slots to be filled. A pair of input and output shows a finished result. The reference gives a reason for the second approach in its closing sentence, which names no particular model version: "Examples help Claude understand the desired style and level of detail more clearly than descriptions alone."